A developer sends a Claude API request from the app's operator service account, names a linked customer in the header, and still gets the charge. The explanation is that the header, `anthropic-user-profile-id`, only identifies the customer's user profile, the record that stands for that customer. Payment is decided in the body, and a body that lacks `billing_policy` is paid by the developer. This is how Linked billing (beta) splits identity from payment. Paying for requests itself isn't open to an organization that Anthropic has limited to billing customers.